`tools.agent_toolset_20260401.configs.web_search` is the block that configures the web search tool for a Managed Agents agent in the Anthropic Terraform provider's `anthropic_beta_agent` resource. It has five attributes, all optional: `allowed_domains`, `blocked_domains`, `enabled`, `permission_policy` and `user_location`. The two domain attributes are lists of strings, `enabled` is a Boolean, and `permission_policy` and `user_location` are nested attribute objects.

```terraform
# inside tools.agent_toolset_20260401.configs.web_search
enabled           = true
allowed_domains   = ["docs.example.com"]
permission_policy = { always_allow = {} }
user_location     = { timezone = "America/Los_Angeles" }
```